Nowhere in the code of a patent-abstract summarizer does anyone say how hard the model should work, and the developer preparing to swap Claude Opus 4.5 for Claude Opus 5.6 takes that to mean there is nothing to carry over. An unset value still has a default, and here it changes with the swap.

The setting is the effort parameter, which Claude Opus 4.5 supports. On the Claude API its default is `high` for Claude Opus 4.5 and for Claude Fable 5.2. Claude Opus 5.6, Claude Sonnet 5.6 and Claude Haiku 5.5 default to `medium`. Changing only the model name would therefore move the summarizer from `high` to `medium`, so the developer should choose the level on purpose.

When checking other Claude models, a missing default effort value means that model doesn't support the parameter.